"Looking for a TripIt alternative?" is the question that one travel plugin in the Claude marketplace puts to prospective users. Its answer is a service where organizing travel sits alongside planning through conversation, searching for travel options and collaborating with other people. The service making this comparison is Tineo, and the positioning against TripIt is Tineo's own claim.